**Q: I'm new to MCP proposals and mine is just guidance for the community, with no new feature. Does it have a category? What kinds exist?**

Yours is an Informational proposal. Specification Enhancement Proposals (SEPs), the design documents of the Model Context Protocol (MCP) project, come in four types:

- **Standards Track** covers a new protocol feature or implementation, or an interoperability standard supported outside the core specification.
- **Informational** covers a design issue or guidance for the community and introduces no new feature.
- **Process** covers a process surrounding MCP or a change to one.
- **Extensions Track** covers a protocol extension.

Had your guidance instead defined an interoperability standard, it would belong on the Standards Track, even if the standard lives outside the core specification.